Claude auto-connect connects an organization's members to a supported app the first time they use it. Two conditions apply: an admin must have turned the feature on, and the member must have an account in the connected app. That account is matched by email. When both conditions hold, the member sees no sign-in screen and goes through no consent step.